A colleague sends Elena, a mobile developer, a block of JSON describing a weather service that Claude Code can connect to. She was about to paste it into a settings file by hand and isn't sure where it belongs.

Claude Code has a command for this case. `claude mcp add-json <name> '<json>'` adds an MCP (Model Context Protocol) server, a connection to an external tool or data source, directly from a JSON configuration. For an HTTP server with a bearer token header, she runs:

```bash
claude mcp add-json weather-api '{"type":"http","url":"https://api.weather.com/mcp","headers":{"Authorization":"Bearer token"}}'
```

The JSON must conform to the MCP server configuration schema, and it must be properly escaped in her shell. To verify that the server was added, she runs:

```bash
claude mcp get weather-api
```